A paralegal has just installed the ip-legal plugin from Anthropic's claude-for-legal repository on a new laptop. Before doing any setup, he types `/ip-legal:customize`, hoping to enter the firm's settings that way.

That command is for adjusting a practice profile that already exists, so the skill tells Claude to begin by reading two files: the plugin config, and the shared company profile one level up.

```
~/.claude/plugins/config/claude-for-legal/ip-legal/CLAUDE.md
~/.claude/plugins/config/claude-for-legal/company-profile.md
```

If the plugin config does not exist, or still contains `[PLACEHOLDER]` values, Claude is told to say: "You haven't run setup yet. Run `/ip-legal:cold-start-interview` first — customize is for adjusting a profile you already have." The paralegal's next step is therefore the cold-start interview, which writes the profile. He can come back to customize afterwards.